Ingrid maintains internal tooling at an architecture studio. She rolled out an add-on for Claude and wants to know whether colleagues merely installed it on Monday or also ran it. Her manager is separately curious about what kinds of content people created that day.

The Claude Platform Organization API handles both questions. Get Plugin Usage returns per-plugin install and invocation usage for a given day, with pagination, so Ingrid can see installs alongside invocations:

```
GET /v1/organizations/analytics/plugins
```

Get Artifact Activity returns artifact-creation activity for a given day, broken out by MIME type, the label that identifies a content format:

```
GET /v1/organizations/analytics/artifacts
```

Since both endpoints report on a given day, Ingrid asks each of them about Monday: `plugins` for her own question and `artifacts` for her manager's.